An engineering manager named Rafael has six developers, two of them part-time, and a list of features longer than next quarter can hold. Some features cannot start until others finish. He needs a timeline that reflects how much his team can really do and in what order.

Rafael's team tracks its work in Craft.io, a product management platform listed in the Claude marketplace. The Craft.io integration for Claude includes an execution planning capability, which the listing describes in three parts: building data-driven roadmaps, planning sprints against team capacity and mapping dependencies between items. Each part matches one of his constraints. The roadmap is the timeline he needs, sprint planning against capacity relates to his limited staffing, and dependency mapping relates to the features that must wait for others. The integration is added through the "Add to Claude" link on its marketplace page.